When it is not yet settled whether a project calls for the Zoom Meeting SDK or for the prebuilt Zoom Video SDK UI Toolkit, the partner-built Zoom plugin has Claude turn to a different skill before the toolkit reference. The plugin's `ui-toolkit/web` skill, which covers the toolkit on the web, says that as long as the Meeting SDK may still be what the user needs, the skill to prefer first is `choose-zoom-approach`.